Anyone looking to add orchestration patterns to an agent workflow of their own is offered a practical framework for doing so in a webinar on claude.com. The example shown in the same session is CodeRabbit's system, in which a planning agent produces and validates structured plans before coding agents take over. The webinar, available on demand, is titled "Plan First, Ship Faster: How CodeRabbit Built Agent Orchestration on Claude."